**On-call runbook: triaging Claude Code refusal alerts by cause**

This alert fires on the OpenTelemetry event `claude_code.managed_settings_resolved` (Claude Code v2.1.274 or later) when `managed_settings.trigger` is `"refused"`, meaning that a managed settings policy stopped the session. The `error.type` attribute exists only on these events. Interactive sessions in untrusted folders don't export them, so the alert count can be lower than the true number of refusals.

**Version problems.** Despite its name, `"version_below_minimum"` covers both directions. Compare the installed version with `requiredMinimumVersion` and with `requiredMaximumVersion`, because a version that is too new produces the same value.

**Policy problems.** `"policy_invalid"` has two possible causes. Either the managed settings contain an error that stops Claude Code from starting, or an admin source failed to load, for a reason other than a denied read, which leaves Claude Code unable to check organization login or provider enforcement. `"helper_failed"` points to a failed run of the policy helper, whose output can serve as the managed settings.

**Provider problems.** `"provider_not_allowed"` means that the managed `allowedProviders` list doesn't allow the API provider the session would use, or the host it would send a provider's traffic to. Only Claude Code v2.1.285 or later reports this value.

**Fetch and gateway problems.** `"force_refresh_failed"` means the settings fetch required by `forceRemoteSettingsRefresh` failed. `"gateway_rejected"` is specific to an HTTP 403 from a Claude apps gateway on the managed settings load. A gateway load that failed for a different reason is one example of `"_OTHER"`, the value for causes that have no dedicated label.

**User decisions.** `"consent_rejected"` records that the user declined the security approval dialog for server-managed settings.